`anthropic::Upload` is the type that the Anthropic Rust SDK's Files API accepts when a file is uploaded. For a file on disk, its constructor is `Upload::from_path`, which is async and can fail. The call therefore takes `.await?` first, and `content_type()` is chained on the result. The finished value goes to `client.files().upload(...)`, which is awaited as well.

```rust
use anthropic::Upload;

let upload = Upload::from_path("invoice.pdf").await?.content_type("application/pdf");
let file = client.files().upload(upload).await?;
```